**A click fails partway through a turn of browser calls**

Suppose `claude-opus-5-6`, using the browser use tool on the Claude API, requests `left_click`, `type`, and `key` in one turn, and the click fails. The typing and key press were planned on the assumption that the click worked, so your application doesn't run them. It describes the click failure in text with `is_error: true`, then answers both skipped calls like the `type` result below. This procedure is the halt rule for batch actions.

```json
{
  "type": "tool_result",
  "tool_use_id": "toolu_01Ez4kLb1nQ2vXo8sJ9pWm3c",
  "toolset_name": "browser",
  "content": "Not executed: an earlier action in this turn failed.",
  "is_error": true
}
```